**Reading tokens, cost and time for an archived Managed Agents session**

Token counts, list cost and web tool requests all come back when a Claude Managed Agents session is archived through the beta Archive Session endpoint. Tokens are split into `input_tokens`, `output_tokens`, `cache_read_input_tokens` and `cache_creation` (`ephemeral_5m_input_tokens`, `ephemeral_1h_input_tokens`). Cost is `list_cost`, a string `amount` with a `currency`. Web activity is `server_tool_use`, with `web_search_requests` and `web_fetch_requests`. These fields, plus `active_seconds`, make up `usage`. For `duration_seconds`, look in `stats`, which has its own `active_seconds` as well.